The Affinity plugin for Claude provides tools for notes and for reminders. Its note tools are `get_notes`, `get_notes_for_entity`, `get_entities_attached_to_note` and `create_note`. Its reminder tools are `get_reminders` and `create_reminder`. Two of the plugin's three create tools therefore fall in this group, the third being `create_list_entry`.